A computer science student, Priya, wants her chatbot to look up the weather through an outside server, but she cannot work out which piece of software talks to which, or in what order.

The Model Context Protocol (MCP), specification version 2026-07-28, lays out a basic tool flow with three parties: the language model (LLM), the client and the server. For discovery, the client sends `tools/list` and receives the server's tools. The LLM then picks one. To invoke it, the client sends `tools/call`, the server returns a tool result, and the client hands that result to the LLM to process.

For Priya's weather lookup, the call step looks like this (the required `_meta` request fields are omitted for brevity, but every request must include them):

```json
{
  "jsonrpc": "2.0",
  "id": 2,
  "method": "tools/call",
  "params": {
    "name": "get_weather",
    "arguments": { "location": "New York" }
  }
}
```